New support hires at a mobile game studio spend their first morning learning house rules, such as never hinting at unreleased levels. The chat assistant that a developer is building in Python on the Claude API has game facts and sample conversations in its prompt, but none of those rules.

They belong in it. Besides static information and examples, a Claude customer support prompt should include important instructions outlining dos and don'ts for how Claude interacts with the customer, and these might draw from brand guardrails or support policies. Anthropic's insurance chatbot example for Claude Opus 5.6 keeps them as a numbered list in a constant named `ADDITIONAL_GUARDRAILS`. The studio's onboarding rules convert directly:

```python
ADDITIONAL_GUARDRAILS = """Please adhere to the following guardrails:
1. Help players with accounts, purchases and gameplay questions.
2. Do not hint at unreleased levels.
"""
```